During code review, Yusuf spots a teammate's launch script for an MCP testing container. It pastes the encryption key straight onto the `docker run` line as a variable value, and the machine is one where other engineers also have Docker access.

Yusuf asks for a change. A key given to the MCP Inspector with `-e MCP_INSPECTOR_SECRET_KEY=…` can be read by anyone who is able to run `docker inspect` or `docker exec`. The key, which encrypts the Inspector's `secrets.json`, should reach the container as a file instead. These two options mount the file read-only and point `MCP_INSPECTOR_SECRET_KEY_FILE` at it:

```bash
-v "$HOME/.config/mcp-inspector/secret-key:/run/secrets/mcp_inspector_secret_key:ro" \
-e MCP_INSPECTOR_SECRET_KEY_FILE=/run/secrets/mcp_inspector_secret_key
```

The script must supply the same key on every run, so it should reuse the existing file and not generate a new one at each launch.